**Highlighting the quoted passage in a plain text source**

*I'm showing the original text in a side panel and want to mark where Claude's citation points. The document is sent as `PlainTextSource` from C#. Do I get positions, or only the quote?*

You get both. In the Claude API C# SDK, a plain text document with citations enabled produces `CitationCharLocation` citations. Each one exposes `CitedText`, the quoted passage, along with `StartCharIndex` and `EndCharIndex`, which locate it by character position. Given `text`, a `TextBlock` from the response:

```csharp
foreach (var citation in text.Citations ?? [])
{
    if (citation.Value is CitationCharLocation c)
    {
        Console.WriteLine($"{c.CitedText} (chars {c.StartCharIndex}-{c.EndCharIndex})");
    }
}
```

The `?? []` is there because `Citations` is null on a block that cites nothing.